**My mental model is that Claude's shell commands in Claude Tag go straight from the sandbox to the internet. Is there anything in between?**

There is: Agent Proxy, Claude Tag's network layer. If Claude runs `curl` against `status.example.com` in your support channel, Agent Proxy receives that request and compares it with domain entries, the per-host rules stored in a Claude Tag Bundle. A matching allow entry lets the call through, and a matching block entry gets it refused.

Two limits apply. Entries depend on Agent Proxy, which a self-hosted environment might bypass, and a block entry doesn't cover every route to a host, such as Claude's fetch tool. You manage entries with the Claude Tag API, a beta for Claude Enterprise organizations only.